**We've got an internal ticketing service with an HTTP endpoint, and none of Anthropic's ready-made tools covers it. What's the usual way to let Claude work with it?**

Write a user-defined tool. This is the most common kind in the Claude API: the vast majority of tool-use traffic is user-defined tools calling application-specific logic, such as database queries, HTTP calls and file writes.

Three things are yours to own. You write the schema describing the operation, you run the code, and you return the results. When Claude wants a ticket, the response includes a `tool_use` block with the tool name and arguments. Your application makes the HTTP call to the ticketing service and sends the output back in a `tool_result` block on the next request.